**`connection_id` as the preferred revocation target**

`connection_id` is the `ocon_…` value that identifies a single Linked billing connection in Claude Platform OAuth (beta). In a revocation request to `auth.claude.com`, it ends that connection and no other, and you should use it whenever you have it. Sending the same request twice is harmless: a connection that has already ended produces an empty `revoked_connection_ids` list.

```json
{
  "connection_id": "ocon_01HV9Z",
  "client_id": "clid_01ABcDeFgHiJkLmNoPqRsTuV",
  "client_assertion_type": "urn:ietf:params:oauth:client-assertion-type:jwt-bearer",
  "client_assertion": "YOUR_CLIENT_ASSERTION_JWT"
}
```